After joining a Zoom Video SDK for Web session mid-way, an app must attach the videos of participants who already had cameras on by itself. The Zoom plugin for Claude's video-rendering guide explains why: no video state events arrive for those people. The same guide holds that remote video rendering otherwise depends on listening to that event, `peer-video-state-change`. Its manual pass loops over `client.getAllUser()`, skips the local user and attaches anyone with `bVideoOn`.

```javascript
for (const participant of participants) {
  if (participant.userId === currentUserId) continue;
  if (participant.bVideoOn) {
    const element = await stream.attachVideo(
      participant.userId,
      VideoQuality.Video_360P
    );
  }
}
```